A junior backend developer, Tomás, needs to request many endpoints concurrently from Python and is unsure how to arrange the HTTP session and the tasks.

He can copy the shape from the Claude Cookbook recipe "Memory & context management with Claude Sonnet 4.6" (published May 22, 2025). That recipe demonstrates Claude's memory tool, which keeps notes in files across conversations. In its demo, Claude reviewed an async API client and wrote this corrected method:

```python
async def fetch_all(self, endpoints: List[str]) -> List[FetchResult]:
    async with aiohttp.ClientSession() as session:
        tasks = [self.fetch_endpoint(session, endpoint) for endpoint in endpoints]
        results = await asyncio.gather(*tasks)
        return results
```

One `aiohttp.ClientSession` is opened and passed to every call. Each endpoint gets one `fetch_endpoint` coroutine, the method that fetches a single endpoint and returns a `FetchResult` dataclass object. `asyncio.gather(*tasks)` runs them concurrently, and the list goes straight back to the caller without touching instance variables.